**Message threads in AWS SDK package 1.1.0 (TypeScript)**

Version 1.1.0 of the AWS SDK package in Anthropic's TypeScript SDK repository (`packages/aws-sdk` in `anthropic-sdk-typescript`) was released on 2026-10-22. Its single feature was an API addition: support for message threads. It came one day after 1.0.0, the release that had added API version 2026-10-21 as a breaking change.